**Worked example: accepting Enterprise Frontier Safeguards terms with several organizations**

A company has Claude Console organizations A, B, C and D under one parent organization. A and B are eligible for Enterprise Frontier Safeguards (EFS, in beta on Claude Platform) and are linked to the company's profile in the Verification Portal (`portal.anthropic.com`). C and D are not linked. An Organization Admin accepts the EFS terms for A.

**Where does the Compliance API turn on?** It turns on for A, and also for B, because B is an eligible organization linked to the same profile. It starts recording activity.

**What about the parent, C and D?** Sharing a parent with A has no effect. The Compliance API spreads neither to the parent nor to the other organizations beneath it.

**Can A's admin switch it off?** No. In a Claude Console organization with EFS, you can't turn the Compliance API off yourself.

**C is linked a month later.** An organization linked to the profile after acceptance can get the Compliance API too. Suppose C processes no protected health information (PHI) yet has no EFS access. The fix is to click **Change** at the end of the portal's **Enterprise Frontier Safeguards** page and answer the PHI question, or to ask the account team if **Change** or the question is missing. A company with a Business Associate Agreement (BAA) and Legacy Zero Data Retention would check the BAA guidance before answering.

**What could block D?** HIPAA readiness would, since an organization with it turned on can't get EFS. Some Anthropic access programs are also incompatible, so the company tells its account team or Anthropic support which ones it uses. The Cyber Verification Program can be combined with EFS.